An interactive fiction game uses Claude Haiku 5.5 as its narrator and resends the growing story each turn. Late in a long session the prompt passes 100,000 tokens. The developer's cost model has two open questions: does the whole session get repriced, and does the cached history soften the jump?

Claude Haiku 5.5 on the Claude API charges higher prices for prompts over 100,000 tokens, and it prices every request on its own. Turns that were already billed keep the prices they were charged, so nothing is adjusted retroactively.

Caching does not exempt a request. One that is over the threshold pays the higher prices even when part of its prompt is a cache hit, meaning content read back from the prompt cache. The cost model should therefore check each request's full prompt length, cache reads and writes included, and choose the price set per request.